A student building a hobby weather site has no budget at all. She wants Claude to be able to look up locations and timezones for her, but she assumes that any official connector from a commercial data company will demand a subscription before it works.

For the IPGeolocation.io MCP Server, that assumption is wrong. This plugin in the Claude marketplace is the official MCP server from ipgeolocation.io, meaning a connector that gives Claude tools from that service, and it supports both free and paid API plans. An API plan is the tier of access an account has to the ipgeolocation.io service. She can use the server with a free plan, and a developer on a paid plan uses the same server. She adds it through the "Add to Claude" link on its claude.com listing.